**The `paths` frontmatter field for Claude Code skills**

`paths` is a frontmatter field in a Claude Code skill's `SKILL.md` that scopes the skill by file pattern instead of by where the skill is placed. It takes glob patterns, and Claude loads the skill automatically when working with files that match. The field suits a skill stored in the repository root's `.claude/skills/` that applies only to certain files, for example a database-migration skill scoped to `**/migrations/**`.